**Q: New to this plugin. During corporate-legal setup it wants me to pick "modules." What are they?**

Modules are the practice areas the plugin covers. Part 0.5 of the cold-start interview in the corporate-legal plugin (from Anthropic's anthropics/claude-for-legal repository) is module selection, which takes 1–2 minutes and asks which of four are part of your regular work:

1. **M&A**: buying, selling, investing or divesting business units.
2. **Board & Secretary**: board meeting prep, minutes, resolutions, committee management.
3. **Public Company**: SEC reporting, disclosure committee, §16 filings, insider trading.
4. **Entity Management**: subsidiary management, registered agents, cap table, annual filings.

You reply with the numbers that apply to you.